`thinking: {type: "between_tools"}` has a narrow range on the Claude API: the model must be Claude Sonnet 5.5 and the effort level must be `high` or below. It is the setting that turns thinking off on that model. Sending it to any other model returns a 400, and so does combining it with effort `xhigh` or `max`. In both of those cases the request should omit `thinking`.

```json
"thinking": {"type": "between_tools"}
```